Mei ships a desktop app on the Claude Agent SDK that pops up an approval dialog before risky actions. A tester reports that a call went ahead before he had clicked anything. Mei assumed her dialog always had the final say.

Her dialog runs through the `canUseTool` callback, which makes her app the permission host, the party that receives permission prompts. The project also has a Claude Code `PermissionRequest` hook, a handler that runs when Claude Code is about to ask permission to use a tool. For a call that reaches `canUseTool`, or a tool passed with `--permission-prompt-tool`, these hooks run alongside the host, and whichever decides first applies. A quick hook returning `"allow"` can therefore settle the call before the tester answers. If Mei wants a person to decide certain calls, the hook shouldn't return a decision for them.